**Our knowledge base articles only have internal IDs, no web links. I thought Claude's `search_result` blocks needed a URL as the source, so should I make up fake ones?**

There's no need for fake links. In a Claude API `search_result` block, which passes your own content to Claude for citation, the `source` field is required, but it takes any stable string. A URL qualifies, and so does an internal identifier such as `kb://article-1234`:

```json
{
  "type": "search_result",
  "source": "kb://article-1234",
  "title": "Article Title",
  "content": [{"type": "text", "text": "The actual content of the search result..."}],
  "citations": {"enabled": true}
}
```

Each citation carries the source you provided, so your internal identifier is what comes back.